**HIPAA requirements rule out one way of shortening requests**

Where HIPAA requirements govern a workload, one Claude Platform technique for smaller requests is off the table: sending only the newest messages while the API rebuilds the rest of the conversation from its own short-lived copy. A client asks for that behavior by adding `thread` to a `/v1/messages` request, and such requests are marked "Not eligible" for HIPAA. The feature is called message threads, and it is in beta under the header `message-threads-2026-08-12`.